For a custom subagent in Claude Code to learn across sessions, it needs persistent memory, and that memory has a scope. The three scopes on offer are `user`, `project` and `local`. You choose one by setting the `memory` field in the YAML frontmatter at the top of the subagent's file. The field isn't required; only `name` and `description` are.